# Worked Example: Adding a Healthcare Industry to a Claude Custom Skill

The Financial Analyzer in the Claude Cookbook custom skills notebook is a custom skill, meaning a set of uploaded files that extends Claude with specialized knowledge. Its initial version has benchmarks for tech, retail, financial and manufacturing companies. The goal is to add healthcare.

**The new data.** Benchmarks live in the `BENCHMARKS` dictionary of the skill's Python script `interpret_ratios.py`. The added entry is:

```python
'healthcare': {
    'current_ratio': {'excellent': 2.3, 'good': 1.8, 'acceptable': 1.4, 'poor': 1.0},
    'debt_to_equity': {'excellent': 0.3, 'good': 0.6, 'acceptable': 1.0, 'poor': 1.8},
    'roe': {'excellent': 0.22, 'good': 0.16, 'acceptable': 0.11, 'poor': 0.07},
    'gross_margin': {'excellent': 0.65, 'good': 0.45, 'acceptable': 0.30, 'poor': 0.20},
    'pe_ratio': {'undervalued': 18, 'fair': 28, 'growth': 40, 'expensive': 55}
}
```

Four ratios run from excellent to poor, while `pe_ratio` has its own scale of undervalued, fair, growth and expensive.

**The edit.** The notebook reads the script into a string named `content` and looks for the end of the dictionary with `insert_pos = content.find(" }\n }")`. It saves the modified text only when `insert_pos` is not `-1`. With no match, it prints that the file structure may have changed and writes nothing.

**The version.** Uploading the edited directory as a new version leaves the skill ID untouched. The update receives a version ID of its own, so the history shows the four-industry original followed by the version with healthcare.

**The check.** A useful test exercises the addition, so the prompt describes MedTech Solutions, a healthcare company with $800M in revenue, and asks for healthcare-specific analysis. It goes through the notebook's own `test_skill` helper with the unchanged skill ID and the configured model name:

```python
response = test_skill(client, financial_skill_id, healthcare_test_prompt, MODEL)
```

The notebook then prints the response blocks whose type is `text`.